`${CLAUDE_PLUGIN_ROOT}` is a variable that expands to the plugin directory in the Model Context Protocol (MCP) configuration of a Claude Code plugin. It relies on environment variable substitution, which all MCP configurations support. The plugin-dev mcp-integration skill says to always use it for portability and gives this example of a server command:

```json
{
  "command": "${CLAUDE_PLUGIN_ROOT}/servers/my-server"
}
```